**We hook Claude up to MCP servers through the MCP connector. Can I run those requests through the token counter first?**

You can't. A request that uses the MCP connector gets an `invalid_request_error` from Claude's token counting endpoint, `messages/count_tokens`. This holds even though the Messages API, the endpoint that creates messages, accepts the MCP connector. It is one of a small set of inputs where the two endpoints differ.

To learn what such a request consumed, send it through the Messages API and look at the `usage` object in the response, which reports the tokens used for requests involving MCP servers.